**Q: I'm setting up new laptops and want to add the Claude Science desktop app to our MDM catalog. Where do I get the installer?**

A: The standalone Claude Science desktop app is no longer offered for download. It has closed, and Claude Science is now in Claude. Access to the standalone app ended on December 16, 2026, or January 8, 2027 for Enterprise. Your mobile device management (MDM) or endpoint tool can push only copies of the app that your organization already has.

Saved work isn't deleted when access ends. Members who have work in the old app can add it to Claude at claude.ai/move-claude-science. Have them do this before you wipe the app's data folder, because a wipe also removes the work they could add to Claude.